**Q: What are my options for scaling Claude Code self-hosted runners?**

There are two. A self-hosted environment, in public beta on Team and Enterprise plans, runs Claude Code cloud sessions on runner processes that you deploy inside your network, and you can scale those runners either way:

- **Fixed fleet:** you run a static set of runner replicas and scale it using the Prometheus metrics that each runner serves.
- **On-demand runners:** the `claude self-hosted-runner orchestrator` subcommand invokes your `spawn-runner` hook to boot one runner per queued session.

With either approach, your orchestrator decides when runners are added or removed. Plan the numbers with the one-owner-per-runner lock in mind, since a runner serves only one owner's sessions at a time.